**Q: Where do valuation, financing and returns show up in a memo from the ic-memo skill, and what goes in each part?**

Two consecutive 1-page sections of the investment committee memo handle them, according to the ic-memo skill in Anthropic's anthropics/financial-services repository.

Deal Terms & Structure (section VI) covers enterprise value and implied multiples, sources & uses (where the deal's funding comes from and where it goes), capital structure or leverage, and key legal terms.

Returns Analysis (section VII) presents base, upside and downside scenarios, with IRR (internal rate of return) and MOIC (multiple on invested capital) across them. It also states the key assumptions driving returns and includes a sensitivity analysis.